Charges can apply to a Claude API response even when the application throws its text away. If a safety classifier cuts an answer off after output has started, the partial output should be discarded, yet the request is billed. An empty `content` array doesn't guarantee a free request either, since certain policy categories are charged before anything is generated. Both cases are refusals, identified by `stop_reason: "refusal"`.